**`getTerminalCommands` and `getOpenEditors` in the Claude Code VS Code extension**

`mcp__claude-vscode__getTerminalCommands` is the tool Claude uses to read your terminal. It returns recent commands started in a workspace folder, limited to terminals that are still open, along with their exit codes and the end of their output.

`mcp__claude-vscode__getOpenEditors` is the tool for listing tabs. Claude receives the paths of the workspace files in your editor tabs, the line numbers in view, and which files have unsaved changes.

Both lookups need extension version 2.1.339 or later. Terminal output can include secrets, and the extension's masking can miss some.